**Top-level effort change mid-conversation**

Changing the top-level effort setting partway through a conversation on the Claude Messages API invalidates the cached messages while keeping the cached system prompt. In Anthropic's October 2026 test of a 101,000-token conversation with a cache breakpoint on the system prompt, such a request read the 20,000-token system prompt and wrote the other 81,000 tokens again. Effort moved from each model's default to `low` on Claude Fable 5.1 and Claude Sonnet 5.5, and to `high` on Claude Opus 5.5 and Claude Haiku 5.5.